**Q:** I figured one `start.sh` in the claude-quickstarts self-hosted sandbox demos would spin up containers in parallel for as many sessions as I send. Is that how it works?

**A:** No, one poller serves one Managed Agents session at a time. The `ant` CLI stops a work item when `on-work.sh`, the script that starts the session's container, returns. The script therefore stays attached to the container until it is done. To run sessions concurrently, start more `start.sh` processes.

A session's container also lingers after the work is finished. Sixty seconds after the agent finishes, the log in the `start.sh` terminal shows this line, and the container exits:

```
session idle after end_turn ...; stopping
```